**We skip Anthropic's SDK and use an AWS SDK directly. What's the parameter for an EFS customer's project, and are there gotchas?**

The parameter is `projectIdentifier`. Pass it the ID of the Bedrock project that belongs to the end customer you enrolled in Enterprise Frontier Safeguards (EFS), the program that keeps retained prompts and responses in customer-controlled storage.

One restriction catches people: once a request on Amazon Bedrock names an end customer's project, it can't use an application inference profile. If your existing calls rely on one, the EFS path needs to be written without it. Remember too that the project isn't the only ID required. The request must also carry the linked profile's `user_profile_id`, or it fails with a 400 error.